A technical trainer records screencasts with Claude Code, and the question "How is Claude doing this session?" keeps popping up mid-take. She has been cutting it out in editing.

That prompt is the session quality survey, and one environment variable turns it off:

```
CLAUDE_CODE_DISABLE_FEEDBACK_SURVEY=1
```

The survey is also disabled whenever `DISABLE_TELEMETRY`, `DO_NOT_TRACK`, or `CLAUDE_CODE_DISABLE_NONESSENTIAL_TRAFFIC` is set, so a machine with any of those is already covered.

Her colleague likes rating sessions now and then and only wants to control how often the prompt appears. For him, the `feedbackSurveyRate` setting in the Claude Code settings file fits better. It takes a probability between `0` and `1` and controls the survey's frequency instead of disabling it.